When would the new person actually arrive? A program manager at a literacy organization needs the answer before he drafts next year's staffing plan, because his team applied to take on a Claude Corps fellow and he has to know which projects can wait for that help. The webinar "Claude Corps Cohort 2: How to Become a Host Organization", given by Anthropic, CodePath and Social Finance, lays out the schedule. According to the webinar, the Cohort 2 timeline begins with intake in October and runs to Basecamp and the fellow's start in late February 2027. He can therefore pencil in late February 2027 as the point when a fellow would begin at his organization, and watch the on-demand webinar for the stages between intake and that start.